**Q: I schedule workshops through Zoom's REST API. If I put people into groups ahead of time, the rooms will just open on their own when the meeting starts, won't they?**

They won't. The Breakout Rooms reference in the Zoom plugin for Claude states that pre-assigned rooms are not auto-opened: the host must open them manually when the meeting starts, and no REST API exists to auto-open them.

Pre-assignment itself works through `POST /v2/users/{userId}/meetings`. Under `settings.breakout_room`, set `"enable": true` and supply a `rooms` array in which each object has a `name` and a `participants` list of email addresses:

```json
{
  "topic": "Team Workshop",
  "type": 2,
  "settings": {
    "breakout_room": {
      "enable": true,
      "rooms": [
        {
          "name": "Team Alpha",
          "participants": ["user1@example.com", "user2@example.com"]
        }
      ]
    }
  }
}
```